**Q: I spent an hour explaining my project to Claude, then it delegated to a subagent that acted like it had never heard any of it. Don't subagents read the chat?**

Not the full chat. In Claude Code, a subagent other than a fork begins with a fresh, isolated context window. It doesn't see your full conversation history, the skills you've already invoked, or the files Claude has already read.

What it works from is a task message: Claude composes a delegation prompt that summarizes the job. In auto mode, the subagent can also receive copies of your recent messages. When a task needs frequent back-and-forth, or its phases share significant context, the main conversation is the better place for it.